**"Cite the source" and "name an owner when unsure"**

Two instructions belong in the prompt for an "Ask the Company" agent in Claude Cowork. The first is to cite the source every time, which makes each answer verifiable, since engineers trust the link rather than the prose. The second is to name an owner when unsure. Asking for "the owning team or channel" gives Claude something to fall back on when it is not confident, so the engineer receives a pointer to follow up on instead of a guess to verify.